**Finding out who belongs to an organization**

An application that needs to see who is in an organization can ask the Claude API for the member roster. The request is an HTTP GET to the path `/v1/organizations/users` on `https://api.anthropic.com`, and the reply is a paginated list of user records. This operation is named List Users, and the API reference groups it with the beta organization endpoints.